At the logistics firm where Mei works, an automated Claude Code run books freight, and the booking tool sometimes asks a question that her application passes to a dispatcher. Dispatchers need a few minutes to reply, and by then the call has already timed out.

The question arrives through elicitation, in which an MCP server (the program supplying the booking tool) asks for input during a tool call. In non-interactive mode, the call times out when its time limit passes with no answer. To give the answer more time, Mei sets a longer `timeout` in that server's configuration entry:

```json
"timeout": 600000
```

The value is in milliseconds, not seconds, so `600000` allows 10 minutes. An answer still has to arrive before that longer limit runs out.